When a client's portfolio contains appreciated or legacy holdings, it carries embedded gains, and an advisor may need to assess how it could move toward a new strategy while potential tax consequences are managed. A listing in the Claude marketplace suggests its connector for this case. The listing is J.P. Morgan Asset Management (55ip), and the capability it describes is limited to existing 55ip clients.